**We benchmark on the i2b2 2010 assertion task, which wants a single label. How do I get there from clinical-note-extract's three axes?**

The clinical-note-extract skill in Anthropic's anthropics/healthcare repository defines a deterministic projection for benchmark scoring against the i2b2/n2c2 2010 assertion task. It maps the `presence`, `temporality` and `experiencer` axes onto that task's flat 6-class label by checking conditions in order:

```
if experiencer != patient        → associated_with_someone_else
elif temporality == hypothetical → hypothetical
elif presence == absent          → absent
elif presence == possible        → possible
else                             → present
```

The first matching condition decides the label. "No family history of early CAD." has presence `absent` and experiencer `family_member`, so it projects to `associated_with_someone_else`. "Rule out PE." has experiencer `patient` and temporality `hypothetical`, so it projects to `hypothetical`.